**Q: What sections are in the final report from privilege-log-review?**

The output template of the privilege-log-review skill, in Anthropic's claude-for-legal litigation-legal plugin, opens with the applicable rule and pinpoint cites, marked `[UNCERTAIN — verify currency]`. It then gives the number of entries reviewed and counts for each state: ✅ confidently privileged, ✅ + ⚠️ kept and flagged, and ❌ recommended for removal. A table of flagged entries shows the issue, evidence for privilege, evidence against, and the question to decide. A second table lists recommended removals, which are recorded but not executed. After that come a count of privileged entries needing no action and the pattern observations. The template states: "Attorney must review all ⚠️ and ❌ before any action."